**`apiServerCIDRs`: where does the value come from, and is the port always 443? This is for the egress gateway in self-hosted Claude Managed Agents on Kubernetes.**

Ask the cluster. This command prints the API endpoint's addresses and its port:

```bash
kubectl get endpoints kubernetes -n default
```

The addresses go in `egress.gateway.apiServerCIDRs` in `cma-values.yaml`. The port is not always 443, and when it differs you also set `egress.gateway.apiServerPort`.

Clusters where Amazon VPC CNI enforces network policy are the exception. There, `apiServerPort` stays at `443`, and `apiServerCIDRs` gets one more entry: the `CLUSTER-IP` printed by the following command, written as a `/32`.

```bash
kubectl get service kubernetes -n default
```